On a Docker Compose host running a Claude Enterprise MCP tunnel, you want to see your route names in the tunnel client's `relay authenticated` lines and no line saying `at capacity`. One search from the deployment directory covers both messages:

```bash
docker compose logs tunnel-client | grep -E "relay authenticated|at capacity"
```

Matching lines confirm that the connect token was accepted by Anthropic, though not that the connection is current or that the domain and certificate are right. Research preview tunnels must be on release 3.0.0 or newer.